**I assumed Claude Academy's "AI Capabilities and Limitations" course was just a run of topic lessons with the try-it-yourself parts saved for the end. Is that how it's laid out?**

No, the "Try It Out" lessons are spread through the course, one for each core topic. "AI Capabilities and Limitations" has four core topic sections, and every one of them holds a pair of lessons:

- Next Token Prediction: "Next Token Prediction", then "Try It Out: Next Token Prediction"
- Knowledge: "Knowledge", then "Try It Out: Knowledge"
- Working Memory: "Working Memory", then "Try It Out: Working Memory"
- Steerability: "Steerability", then "Try It Out: Steerability"

You reach each "Try It Out" lesson directly after the lesson on its topic, before the course moves to the next section.